**Handling recorded sound and format conversion**

Before a Claude and ElevenLabs voice assistant is fit for production, it has to capture the user's speech live, using the right audio formats and sample rates. It also has to move audio between formats (PCM, WAV) without introducing encoding artifacts. In the Claude Cookbook notebook "Low latency voice assistant with ElevenLabs", the first requirement is listed as Microphone Input and the second as Audio Quality.